**Q: Google Cloud, Anthropic managed setup for Claude. URL and auth for archiving a vault?**

Send a POST to `claude.googleapis.com`. The URL contains your Google Cloud project, `locations/global` and your workspace ID, followed by `/invoke` and the beta Archive a Vault path `/v1/vaults/$VAULT_ID/archive`. Authentication is a bearer token printed by `gcloud auth application-default print-access-token`.

```bash
curl https://claude.googleapis.com/v1/projects/$ANTHROPIC_GOOGLE_CLOUD_PROJECT/locations/global/workspaces/$ANTHROPIC_GOOGLE_CLOUD_WORKSPACE_ID/invoke/v1/vaults/$VAULT_ID/archive \
    -X POST \
    -H 'Content-Length: 0' \
    -H 'anthropic-version: 2026-10-21' \
    -H 'anthropic-beta: managed-agents-2026-04-01' \
    -H "Authorization: Bearer $(gcloud auth application-default print-access-token)"
```

`$VAULT_ID` is the identifier of the vault, the object holding credentials that agents use during sessions. The request has an empty body, hence `Content-Length: 0`, and it also carries the version header `2026-10-21` and the beta header `managed-agents-2026-04-01`.